**How many tokens, how much money, how long**

Anyone weighing a budget for a Claude app's eval has three questions, and a small pilot run answers each. Token volume is measured per case, counting input and output from the app and also from the grading model when one is used as judge. An average would hide how far cases differ, so the volume appears as `min / median / max`. Money follows from multiplying tokens by the provider's per-token prices, and time comes from scaling the pilot's duration. These answers are named tokens per case, dollars per full run and wall-clock per full run.